The Sessions page of the Claude Console (`platform.claude.com/sessions`) is where Claude is connected to a server behind an MCP tunnel, a Claude Platform research preview feature. Click **Create session**, select **Create new agent** from the **Agent** dropdown, name the agent, and keep the prefilled model. Under **MCP servers**, click **MCP server** and select the tunnel. For the quickstart's sample server, set **Subdomain** to `echo` and **Path** to `mcp`. Select an environment, then click **Create session**.